**My generated interview questions are hard to scan in the notebook output. Any simple way to space them out?**

Split the text on blank lines and print the pieces one at a time. That is how the Claude Cookbook's Deepgram notebook (April 10, 2024) shows the interview questions Claude writes from a transcript. With `response` as the result of `client.messages.create` in the Anthropic Python SDK:

```python
content = "".join(block.text for block in response.content if block.type == "text")
parts = content.split("\n\n")

for part in parts:
    print(part)
    print("\n")
```

The first line merges the response's text blocks into one string. Calling `content.split("\n\n")` cuts that string wherever two newlines occur, and the loop prints every part with an additional line break after it.